**Q: Two API calls got my Claude calendar demo working: ask, run the tool, send the result back, print the reply. Can I ship that design?**

Only if every task needs exactly one tool call, because that assumption is baked into the structure. One request, one tool call and one follow-up leave no room for a second round. Real jobs often take several: `claude-opus-5-6` might create a calendar event, read the confirmation that your code returns, and then decide to create another. A two-request program has no step that handles the second call.

The remedy is the agentic loop, a `while` loop that keeps executing the tools Claude requests and feeding their results back. It continues for as long as the response's `stop_reason` is `"tool_use"` and finishes when the value changes.